`files-api-2025-04-14` is the old beta header of the Claude Files API. The API is out of beta, so the header is no longer required. Requests that still include it keep working, with one consequence: they receive the old beta response shapes. It is distinct from `managed-agents-2026-04-01`, the Managed Agents beta header that a `files.list` request filtered by `scope_id` does require.